**Q: I'm new to Claude Managed Agents. I uploaded a CSV through the Files API, so how does my agent actually see it, and where does it end up?**

You mount it into the session, which is one running instance of your agent with its own sandbox state. Add an entry to the session's `resources[]` with `type` set to `"file"`, the `file_id` from your upload and a `mount_path`:

```
{type:"file", file_id, mount_path}
```

The file lands under `/mnt/session/uploads/` in the sandbox. It is mounted read-only, so the agent can read your CSV there but cannot change it. A single Claude Managed Agents session can have at most 500 files.